`validate.py`, the file checker in the `pptx` skill of Anthropic's anthropics/skills repository, does not catch everything PowerPoint repairs, and the skill warns that "A pass is not proof of a valid file." A chart element repeated past its limit, for example, passes. The skill adds a rule for animations: when Claude deletes an animated shape from a template slide, it must also delete the slide's `<p:timing>` element, which removes the slide's animations with it. Otherwise PowerPoint offers to repair the deck.